**What the Claude Agent SDK handles for you**

The Claude Agent SDK, offered for Python and TypeScript, takes care of orchestration, tool execution, context management and retries. That leaves your code with the job of consuming the stream of messages that `query` produces. Its distinguishing trait is that Claude executes tools directly rather than asking you to implement them, so an agent can read and edit a file such as `utils.py` on its own.